**Is retrying the only cure for failed summaries in a tool loop?**

*Our ticket-triage bot passes `tools` and uses threshold compaction on Claude Opus 5.5. We just resend when the summary fails. Anything preventive?*

Yes. Threshold compaction (beta, Messages API) has an `instructions` setting for the summarization prompt. Failures of this kind arise when the model calls a tool mid-summary, so fill `instructions` with a prompt that bans tool calls outright, for example:

```text
Summarize the transcript inside <summary></summary> tags. Include relevant information in the summary for continuing the task in the next context window. Do not call any tools while writing this summary; respond with text only.
```

Your `tools` stay in the request. One exception applies: a message thread doesn't accept `instructions`, so this prevention isn't available for threads.